The test for promptable and non-promptable offerings settles one question for a company offering Enterprise Frontier Safeguards (EFS) to its Claude customers, a beta capability: "Can end users send open-ended prompts and get open-ended output?" An answer of yes makes the offering promptable. When that company also holds the key and the bucket where safety data is stored, every customer must be eligible for EFS. Onboarding a customer then means getting their user profile approved, which is the API record that separates that customer's requests from everyone else's.